Mid-afternoon, a customer support manager rewrites the guidance Claude follows in her team's Slack channel. A colleague then reports that a conversation begun that morning still follows the old wording, and asks whether the edit failed.

The old wording in that conversation does not mean the edit failed. In Claude Tag, the guidance is the `instructions` field of a Bundle, the package attached to a Slack channel or workspace. It is changed with Update Bundle in the beta Organization API:

```
POST /v1/organizations/claude_tag/bundles/{bundle_id}
```

A change to the instructions reaches only sessions that start after it. Sessions already running keep the instructions they started with, which explains the morning conversation. To check her new wording, the manager looks at a session that began after the update went through.